**A Chat or Cowork choice in the message box**

Tomás maintains a seating-chart UI that his MCP server renders in Claude as an MCP App. He wants Claude to move guests between tables on screen, but he isn't sure his account is suitable for trying it. When he starts a conversation on the web, the message box asks him to pick **Chat** or **Cowork**.

That choice settles the question. App tools, which an MCP App's view registers so that Claude can change what it shows, are tested in a conversation with the unified Claude experience, which combines chat and Cowork. An account whose message box offers **Chat** or **Cowork** doesn't have that experience.

On Team and Enterprise plans, an Owner or Primary Owner controls it with the **Chat and Cowork unified** setting in **Organization settings > Capabilities**, so Tomás asks his organization's Owner about that setting.